**How to respond to three short Claude Code messages**

Some Claude Code messages are brief and don't name the control that relates to them. Three of these each map to exactly one feature, setting or variable.

**Step 1: Read the message in full.** Two of the three contain the word "limit", but they concern unrelated things: one is about MCP (Model Context Protocol) tools and the other is about thinking.

**Step 2: Match it to its control.**

- If you see `MCP tools exceed the API's limit`, configure tool search, the Claude Code feature that addresses this message.
- If you see `The last attempt reached the limit while still thinking`, lower the effort level.
- If you see `1M context is turned off`, look at the `CLAUDE_CODE_DISABLE_1M_CONTEXT` variable.

**Step 3: Change the matching control.** Suppose a developer gets the thinking message midway through a task and assumes the 1M context variable is responsible. The variable is linked to the `1M context is turned off` message, while the fix for an attempt that hit its limit during thinking is a lower effort level. Likewise, a developer who sees the MCP message should go to tool search, because effort level is the remedy for the thinking message.

The mapping holds wherever Claude Code runs: the CLI, the Desktop app and cloud sessions all wrap the same Claude Code CLI, so these messages and their fixes carry across the three.